**`--mcp-config` from a runner wrapper script**

`--mcp-config` lets a wrapper script, the executable a Claude Code self-hosted runner starts in place of the Claude Code binary, supply a file of MCP servers. Append it after `"$@"`:

```bash
exec "$CLAUDE_RUNNER_CLAUDE_BIN" "$@" --mcp-config /etc/claude/mcp.json
```

The wrapper has to pass the full environment to the child, as `exec` does, for those servers to keep running when the session's delivered servers are updated mid-session. Before v2.1.299, the file's stdio, HTTP and SSE servers shut down at the first such update that didn't name them. Self-hosted environments are in public beta on Team and Enterprise plans.